Opening a tested Sign in with Claude OAuth app (beta) to any Claude user takes two clicks on identically labeled buttons, plus Anthropic's approval. The first click happens on the app's page in the Claude Console and the second in the dialog box that follows. Between them, you might be asked to complete **Prove your domain**, decide on **Include your connectors**, and tick a checkbox accepting terms, though not every app sees all of these. Both buttons read **Submit for review**.